Prompt injection, in Claude for Google Workspace (the beta Claude sidebar for Google Docs, Sheets, and Slides), refers to instructions that someone else wrote into a file, sometimes hidden in white text or tiny fonts. Claude treats document content as data rather than commands and labels hidden text that it finds. It is designed not to follow a document's instruction to share the file, fetch a link, or contact anyone. You should still review proposed actions before approving them, especially in files from outside your organization.